# Decision Guide: Which Zoom Interface Fits an AI Companion Task?

Zoom AI Companion provides meeting summaries, transcripts and other AI features, and different interfaces expose different parts of it. The answers below follow the AI Companion Integration guide in the partner-built Zoom plugin (anthropics/knowledge-work-plugins).

**You want transcript text while people are talking.** Choose the RTMS SDK, which streams live transcripts. Plan for RTMS access approval from Zoom and for servers that can handle WebSocket connections. The plugin's `rtms` skill holds the full documentation.

**You are building a meeting bot.** The guide states that the Meeting SDK, used for embedded meetings, does not support bots, and it names RTMS as the replacement.

**Your web app embeds meetings and must know whether AI Companion is available.** Call `ZoomMtg.getAICompanionStatus()` in the Meeting Web SDK. Meeting settings govern the features, and the SDK honors both account-level and meeting-level AI Companion settings.

**You want to send a summary to participants afterward.** Build the post-meeting summary pipeline. It reacts to the `meeting.ended` webhook, waits for processing, retrieves the summary using the meeting's UUID, stores it in a database and sends it out. The guide's example waits 60000 ms, with the caveat that processing time varies and a webhook can be used in place of the delay.

**You want conversations from the AI Companion panel.** Use the Conversation Archives API, labeled new in September 2025, by requesting `https://api.zoom.us/v2/users/{userId}/conversation_archive` with an `Authorization: Bearer` access token. The guide cautions that most panel features are not available via API.